No beta header was needed for one Claude feature that Anthropic reported as available on Amazon Bedrock on November 21, 2025. A developer building on Bedrock could use it from that day forward and leave beta headers for it out of the request. The feature in question was search result content blocks.